Chunking text, working with embeddings, BM25 lexical search, a pipeline with multiple indexes, reranking, and contextual retrieval are studied together in the fifth module of Claude Academy's course for using Claude through Google Cloud's Vertex AI. The module also walks through the complete RAG flow and how to implement it. RAG stands for the module's title, "Retrieval Augmented Generation", in the course "Claude on Google Cloud".